**I'm following the Claude Academy course on Claude with Google Cloud's Vertex AI and wrote my re-ranker. Do I have to call it myself after every search?**

No. In the course's Python example code, you pass the re-ranker function to the retriever as a parameter:

```python
retriever = Retriever(bm25_index, vector_index, reranker_fn=reranker_fn)
```

The first two arguments are the BM25 index and the vector index that make up the hybrid search. The `reranker_fn` argument is your function, which sends the merged search results and the user's question to Claude and returns the document IDs in their new order. Once it is passed in this way, the re-ranker function gets called automatically after the initial hybrid search completes.